**Decision guide: Plugins API, Bundle plugins endpoints, or claude.ai?**

Managing the plugins that Claude uses in Slack involves three places. Plugins reach Claude's sessions through a Claude Tag Bundle, which is attached to Slack channels and workspaces and adds components such as skills, hooks, and MCP servers. The Bundle plugins endpoints are part of the Claude Tag API, a beta for Claude Enterprise organizations only, with the header `experimental-claude-tag-2026-10-21`.

**You want to upload a plugin or edit its contents.** Use the Plugins API. The Bundle plugins endpoints read and set which plugin IDs a Bundle holds.

**You want a version-controlled plugin list, or a pipeline that gives a team a plugin.** Use the Bundle plugins endpoints.

**You need the `plugin_` ID of something your organization published.** Ask the Plugins API for a list with `owner_type=organization` and take the `id`. Having an ID doesn't guarantee acceptance: the Claude Tag API rejects a plugin that fails its conditions for adding plugins.

**You need the ID of a plugin that Anthropic published.** These don't show up in the Plugins API list. Read the plugins of a Bundle that should run it, add the plugin to that Bundle in claude.ai, and read again. The ID that newly appears is valid for other Bundles as well.

**You need a plugin to stop loading.** Use the Bundle plugins endpoints and claude.ai together. The API removes it from Bundles it can change. Finish in claude.ai, because listing Bundles can overlook attachments to all of Slack, to a workspace, or to a channel where a member or admin added the plugin.